The **Connection** step of the Claude connector submission portal asks a developer how users reach a remote MCP (Model Context Protocol) server. It offers three answers, and the developer picks one. **Universal URL** means that every user connects to the same address. **Multiple URLs** means that the developer lists a fixed set of labeled URLs, such as one per region, and users choose one when they connect. **URL pattern** means that each user enters their own URL, which has to match a regular expression that the developer supplies.